**Anthropic's list of outbound IP addresses for Claude Tag**

Anthropic's list of outbound IP addresses gives the source addresses that Claude Tag uses when its sessions run in an Anthropic-hosted environment. It matters for any service to be connected that restricts access by source IP, such as a data warehouse, an internal API, or a GitHub organization with an IP allow list. The team managing that service adds the listed addresses to the service's allowlist and checks the list at the time it creates the rule.